**Writing the address comparison for Sign in with Claude, with assertions (Python)**

When an ID token from Sign in with Claude (beta) carries a `sub` that your app hasn't seen, Step 5 checks whether an existing account has the same email address. A case-insensitive query on the token's `email` claim finds candidates, but the database may return addresses that merely look equal to it. Linking to one of those could put your user inside another person's account, so each candidate passes a second test in code.

```python
import string

ASCII_LOWER = str.maketrans(string.ascii_uppercase, string.ascii_lowercase)


def same_address(stored: str, claim: str) -> bool:
    return stored.translate(ASCII_LOWER) == claim.translate(ASCII_LOWER)


assert same_address("Lee.Park@example.com", "lee.park@example.com")
assert not same_address("leepark@example.com", "lee.park@example.com")
assert not same_address("lee.park+news@example.com", "lee.park@example.com")
assert not same_address("Émile@example.com", "émile@example.com")
```

The translation table covers A to Z and nothing more. A built-in case function is avoided because it might alter other letters too, and the fourth assertion guards against that. The second and third assertions confirm that dots and anything following a `+` stay in the address, and that the full strings must be identical.

A `False` result means the account doesn't have this user's address, and you leave that row as it is.

Two shortcuts can bypass this function. One is an upsert keyed on the address. The other is an authentication library that links accounts by email on your behalf. Use either only if it obeys every rule of Step 5, this comparison included, along with the handling of the `email_verified` claim: when an account has the address and the claim is absent, the user must log in to that account once before you link it.